How long did idle sessions normally keep their files? A cinema chain's engineer needs that number while rolling the showtime-planning agents back to an earlier release, and two colleagues remember different answers.

During a self-hosted Claude Managed Agents rollback, the usual workspace retention value is noted before it is set to `0`. It is `CMA_SANDBOX_WORKSPACE_KEEP` in `.env`, or `dispatcher.retentionDays` on Kubernetes. The old release's files can lack it or hold an older value, so the engineer reads it in the newer release's `.env`, or runs this for each release of the sandbox chart:

```
helm get values <release> --namespace <namespace>
```

A `0` found there may be temporary, set for a pause, a rollback or a restore. If so, the value to note is the one from before that. When the value can't be found, the engineer notes `0`, unless it is certain that nobody set one.